To keep deployment simple, Sofia packed everything into one long-lived virtual machine: the desktop, her Python agent script, the API key, a shared folder from her laptop and open internet access. Every job reuses that machine.

For a driver built on the Anthropic Python SDK's beta computer toolset (`computer_toolset_20260801`), this layout should be split, because on-screen content can try to steer the model into harmful actions. The desktop belongs in one container or VM per session. That environment gets no credentials and no host mounts, so the shared folder goes. Its outbound network access (egress) is limited to the hosts that the task needs.

The model loop, the toolset object and the API key all stay outside the container or VM. Her `BetaAbstractComputerToolset20260801` subclass reaches the desktop through a backend such as a VNC client or a remote-desktop API.